Marta runs a small flower shop, and her laptop holds years of invoices, supplier forms and photos of arrangements. She already talks to Claude about her business and wonders whether it could handle the files sitting on her own machine, instead of her copying things into a chat one at a time.

Desktop Steward is a plugin in the Claude marketplace made for this. It lets Claude work with a user's files, and it does so through a separate program, the Desktop Steward app, on the user's computer. The listing says the plugin works with the free Desktop Steward app, so the app itself costs Marta nothing. Two pieces are involved: the app on her laptop, and the plugin, which the marketplace page offers through its "Add to Claude" link.